`anthropic_beta_claude_tag_slack_workspace` identifies its workspace through `id`, which takes the Claude Tag ID that starts with `slws_`. Its sibling, `anthropic_beta_claude_tag_slack_channel`, works differently: its `slack` argument takes the workspace and channel IDs that Slack itself assigns. Both belong to the Anthropic Terraform provider's support for Claude Tag, a beta API for Claude Enterprise organizations only. The similarly named `anthropic_workspace` resource has nothing to do with Claude Tag and manages a Claude Platform workspace.